**`"local"` in `setting_sources` (Claude Agent SDK, Python)**

`setting_sources` is the `ClaudeAgentOptions` field that selects which filesystem settings an agent loads. Its `"local"` value loads `.claude/settings.local.json`. When the list is set explicitly, hooks configured in that file load only if `"local"` is in it. Hooks are scripts that run automatically on events such as tool calls. The Claude Cookbook's chief of staff agent notebook, published September 12, 2025, keeps its hook configuration there and so passes two sources:

```python
options = ClaudeAgentOptions(
    model="claude-opus-5-5",
    cwd="chief_of_staff_agent",
    allowed_tools=["Bash", "Write", "Edit", "MultiEdit"],
    setting_sources=["project", "local"],
)
```

Since claude-agent-sdk 0.2, an unset `setting_sources` loads every source, including personal `~/.claude` settings.